Archiving a session and deleting it are different requests with different results in the beta namespace of Anthropic's TypeScript SDK. The archive request is a POST whose reply is the `BetaManagedAgentsSession`, sent by `client.beta.sessions.archive`. The removal request uses the DELETE verb and replies with `BetaManagedAgentsDeletedSession`, sent by `client.beta.sessions.delete`.

```ts
// POST /v1/sessions/{session_id}/archive
client.beta.sessions.archive(sessionID, { ...params })

// DELETE /v1/sessions/{session_id}
client.beta.sessions.delete(sessionID, { ...params })
```